Marta's support-triage agent must stay on Opus because her manager will not approve a model change. She already uses prompt caching, which reuses tokens across turns, and still needs a lower cost per ticket.

The effort setting on the Claude API is a lever that leaves the model in place. In the Python SDK it is passed to `client.messages.create` as a parameter:

```python
output_config={"effort": "medium"}
```

The Claude Cookbook notebook "Cost Optimization on the Claude API" (August 9, 2026) tested three levels on a cached Opus insurance-claims agent, with two trials each. In the saved run every trial passed 10/10 claims, while cost per task fell from about $0.15 at high effort to about $0.137 at medium and about $0.121 at low. That result belongs to ten claims in a nondeterministic agent loop, so Marta should repeat the comparison on her own tickets before lowering effort.